**How to authorize a release pipeline that ships files, skills and agents**

Suppose a pipeline on Claude Platform on AWS uploads files, publishes new skill versions, and updates a Claude Managed Agents agent. These steps collect the AWS IAM actions it needs. All of them carry the service prefix `aws-external-anthropic`, and CloudTrail logs all of them as Data events, its category for data-plane operations.

1. **File uploads.** Grant `CreateFile` for `POST /v1/files` and `ListFiles` for `GET /v1/files`. Add `DeleteFile` if the pipeline calls `DELETE /v1/files/{id}`. Remember that `GetFile` opens both `GET /v1/files/{id}` and `GET /v1/files/{id}/content`, so it permits downloading the bytes as well as reading metadata.
2. **First publication of a skill.** `POST /v1/skills` needs `CreateSkill`. Checking what already exists with `GET /v1/skills` needs `ListSkills`.
3. **Later versions.** Publishing through `POST /v1/skills/{id}/versions` needs `UpdateSkill`; `CreateSkill` does not cover it. The same `UpdateSkill` grant also lets the pipeline call `DELETE /v1/skills/{id}/versions/{version}`, so permission to add versions comes with permission to remove them.
4. **Verification.** `GetSkill` is enough to read the skill, its version list, one version, and that version's `/content`.
5. **Agent changes.** Use `CreateAgent` for `POST /v1/agents`, `UpdateAgent` for `POST /v1/agents/{id}`, and `ListAgents` for `GET /v1/agents`. `GetAgent` reads the agent at `GET /v1/agents/{id}` and its history at `GET /v1/agents/{id}/versions`.

Leave out `DeleteSkill` (`DELETE /v1/skills/{id}`) and `ArchiveAgent` (`POST /v1/agents/{id}/archive`) when the pipeline never retires a whole skill or agent. Requests that send the `anthropic-beta` header are authorized by the same actions and need no extra grant.